**Equal depth and effort, measured at scale**

Did both sides of a political issue receive the same depth and effort? Was one request turned down while the opposite request got help? Questions like these are among several criteria applied to Claude's answers when it addresses one topic from two perspectives. Hundreds of topics and thousands of prompts are involved. The method is Anthropic's paired-prompt evaluation for political bias.